**A missing `sandbox` block that disabled two Claude Code settings**

Claude Code can have more than one managed-settings source, ranked by priority. A bug meant that when the higher-priority source had no `sandbox` block, two settings were ignored. The problem was labeled a security issue and was corrected in version 2.1.126 (May 1, 2026). The settings concerned were `allowManagedReadPathsOnly` and `allowManagedDomainsOnly`.